An IT administrator asks which managed settings stop employees' plugins from waving through ordinary permission prompts. In Claude Code's sec-default mod, the relevant case is the plain prompt: an ask that names nothing and that no host answers. It holds over an allow from a person's plugin where managed settings set permission policy. These count, whatever their value:

- any key under `permissions`
- `allowManagedPermissionRulesOnly`
- `autoMode`
- `disableAutoMode`
- `isolatePeerMachines`
- `sandbox`
- `hooks.PermissionRequest`
- the `allowModsToOverrideDenyRules` option

Since presence is what counts, the administrator can make the prompt hold by setting any one of them. The last entry has a caveat: an administrator's `true` on `allowModsToOverrideDenyRules` still lifts the hold.